**Splitting Claude API cost by kind of identity**

To compare spend by users, service accounts, federated identities and API keys without listing each identity, group by kind. The rows then read `user_actor`, `service_account_actor`, `federated_actor` or `api_actor`. Those same strings label full actor objects, which carry `user_id`, `service_account_id`, `provider` plus `subject`, or `api_key_id` respectively. The kind appears in `group.actor_type`, agrees with `actor.type` whenever `actor` is set, and is populated only if requested from the beta Get Cost By Dimension endpoint:

```http
GET /v1/organizations/analytics/cost?starting_at=2026-09-01T00:00:00Z&group_by[]=actor_type
anthropic-beta: analytics-usage-cost-2026-08-24
```